`content_block_delta` events can be filtered manually to read streamed Claude text in the Anthropic TypeScript SDK, but that is the more laborious of two routes. The code has to test the event type, test the delta type and then reach into `event.delta.text`. The stream's `text` event removes those steps by providing only the delta string.

```typescript
// Manual filtering
for await (const event of stream) {
  if (
    event.type === "content_block_delta" &&
    event.delta.type === "text_delta"
  ) {
    process.stdout.write(event.delta.text);
  }
}

// Simpler alternative
stream.on("text", (delta) => process.stdout.write(delta));
```